**Several of my Claude requests will need the same document. In Go, how do I store it once and get something I can point to from each request?**

Use the Files API, which is out of beta and available as `client.Files` with no beta header in Go SDK 1.65.0 or later. Upload the document with `client.Files.Upload`, then keep the `ID` field of the metadata it returns:

```go
f, _ := os.Open("./upload_me.txt")
defer f.Close()

meta, err := client.Files.Upload(ctx, anthropic.FileUploadParams{
    File: anthropic.File(f, "upload_me.txt", "text/plain"),
})
```

`meta.ID` is the `file_id`, the identifier that subsequent message requests use to reference the stored file. If you gave the upload an expiry, a message that references the file after it has expired fails.